# Checklist: selecting Claude Fable 5.2 for adaptive thinking on Microsoft Foundry

Run through these checks before committing a Messages API project on Microsoft Foundry to Claude Fable 5.2. Adaptive thinking means that Claude, not a fixed token budget, determines whether each request gets reasoning and how much.

**☐ Identify the host.** Foundry comes in two forms, hosted on Anthropic and hosted on Azure, and each has its own model list for adaptive thinking.

**☐ If Anthropic hosts, go ahead.** Claude Fable 5.2 is listed there, beside Claude Fable 5.1 and Claude Fable 5. The Mythos family has three entries too: Claude Mythos 5.2, Claude Mythos 5.1, and Claude Mythos 5. Claude Models on Google Cloud (Google managed) offers the same six models through the Messages API.

**☐ If Azure hosts, stop.** Its adaptive thinking list has no Fable model of any version. Swapping to a Mythos model doesn't help, because that family is absent as well. On Foundry, both families appear under Anthropic hosting only.

**☐ When staying on Azure with Opus, pick a listed version.** The choices are Claude Opus 5.5, Claude Opus 5, and Claude Opus 4.8. Claude Opus 5.6 is not on the Azure-hosted list, and neither is Claude Opus 4.7 or Claude Opus 4.6.

**☐ Plan how to reduce reasoning.** Claude Fable 5.2 is one of three models, with Claude Sonnet 5.5 and Claude Haiku 5.5, on which a prompt doesn't reliably cut thinking. Lower the effort level, the setting that steers thinking depth, and track `thinking_tokens` in the response's usage to see what the change did.